**It browsed yesterday, but the new chat doesn't**

A recruiter on a paid Claude plan had Claude open job boards in Chrome from a Claude Desktop chat. In a fresh chat the next morning, Claude doesn't touch the browser, and she suspects that her setup broke.

The likely cause is a default. Claude in Chrome, the extension that lets Claude operate websites, is disabled by default in chats and must be enabled manually for each conversation. She turns it on from the "Connectors" drop-down in the new chat.

If it is missing from that drop-down, these steps connect it in the desktop app:

1. Click your initials in the lower left corner, then select "Settings."
2. Find Claude in Chrome in the list and click "Configure."
3. Toggle the connector on, then download and install the extension if it isn't installed yet.

Completing them adds Claude in Chrome to "Connectors."